Mei clones a colleague's repository, opens Claude Code in her terminal, and sees a startup message about telemetry variables that she never set. She wants to know which ones it means before she changes anything.

The message comes from the `env` block in the repository's project settings (`.claude/settings.json`) or local settings (`.claude/settings.local.json`). On Claude Code v2.1.282 or later, those files can't set the OpenTelemetry variables that turn telemetry on, choose where it goes, or choose what it captures, apart from a few values that turn something off. When either file sets a variable in this group, a local interactive session shows a notice at startup.

Mei runs `/status` in the session, or this command:

```bash
claude doctor
```

Both show which variables Claude Code ignored and which turned telemetry off. They list names and never values, so she opens the settings file to read the values themselves.